**We've set `fail_on` for pull requests in the Claude Security GitHub Action. I believe scheduled runs use the same threshold unless we say otherwise. Is that so, and can we drop or postpone the suggested fixes?**

You have it right: `scheduled_fail_on` covers scheduled and manual runs, and it follows `fail_on` by default. `fail_on` sets which findings fail the job. It accepts `confident-high`, `high`, `medium`, `any` or `never`, and defaults to `high`.

Suggested fixes are controlled by `suggest_patches`, which defaults to `true`. Setting `false` leaves them out. Setting `later` leaves them to a second job, which takes the first job's `report` output as its own `report` input and then drafts and posts only the fixes.